The contributing guide of the Anthropic SDK for Rust (`CONTRIBUTING.md` in anthropics/anthropic-sdk-rust) directs both problem reports and questions to the same place, a GitHub issue. For a bug report, it asks for five kinds of information: steps to reproduce, expected behavior, actual behavior, environment details, and relevant logs or error messages.